Workload Identity Federation (WIF) is an authentication method for the Claude Platform in which short-lived, scoped credentials take the place of static API keys. Anthropic announced on June 17, 2026 that WIF had become generally available. A workload using it presents an identity it already holds, such as an AWS IAM role or a GitHub Actions token, to gain access to the Claude API.